**Manager and user expense tools in the Navan plugin for Claude**

The Navan plugin's Claude marketplace listing has three tools with the `expense___manager_` prefix and one with the `expense___user_` prefix:

```
expense___manager_searchTransactions
expense___manager_getTransactionDetails
expense___manager_updateTransaction
expense___user_attachReceiptToTransaction
```

All four names refer to transactions. The manager tools are named for searching, getting details and updating, and the same three operations also appear under the `expense___admin_` prefix. The user tool is named for attaching a receipt to a transaction.